**Q: I'm new to recruiting, and I assumed a flood of applications is good news for an employer. Wasn't Braintrust's main problem getting enough people to apply?**

No, the challenge Braintrust described was the overwhelming volume of applications for popular roles, which made it hard to match quality candidates with opportunities efficiently. Elena Luneva, Chief Product Officer at the AI-powered recruiting platform, put the scope of the issue this way in Anthropic's case study: "over 800 applicants might apply to a role, and only 10% are real." By her account, then, the large majority of such a pile is not real applicants. Braintrust uses Claude to speed up hiring for its clients.